From 40 hours to 2 minutes is the reduction in credit memo prep time that Anthropic's guide to Claude for the financial industry reports as already achieved. The agents behind it handle credit analysis and compliance, and they run on a body of data covering 600M+ entities, 2 billion ownership links and cross-domain risk. That data is Moody's connected intelligence, and the agents are Moody's own.